**The OpenAI SDK compatibility layer for the Claude API**

Anthropic's OpenAI SDK compatibility layer lets code written against an official OpenAI SDK send its requests to the Claude API. Only a few code changes are needed before a developer can evaluate what Anthropic's models can do. Its main purpose is testing and comparing model capabilities. For most use cases, Anthropic does not consider the layer a long-term solution or a production-ready one, so it suits an evaluation better than it suits the foundation of a lasting product.